**Changing SharePoint lists, pages and files with Claude**

Adding, editing or deleting SharePoint list items through Claude for Government's Microsoft 365 connector takes the `Sites.ReadWrite.All` permission plus **SharePoint lists and page publishing** under **Optional tools**. Publishing a SharePoint page, or creating a sharing link for people inside the agency's Microsoft tenant, likewise needs its optional tool (Claude Desktop 19.9903.0 or later), but the permission is a different one. It is the same permission that lets Claude create, replace, rename, move, copy and delete OneDrive and SharePoint files and folders the member can edit: `Files.ReadWrite.All`.